**Three criteria for picking a Claude model**

Selecting a model on Claude Platform comes down to three questions. The first is about capabilities: which features does the application depend on? The second is about speed: how soon must a response arrive? The third is about cost, and the budget in question covers development work as well as production traffic.

The answer to these questions is not always a different model, because the platform offers two controls that shift the balance within a single model.

Fast mode addresses speed. On the models that support it, fast mode raises output speed by up to 2.5x, and that speed is billed at premium pricing. A team that likes its model's answers but needs them sooner can pay for faster output, provided that its model is among the supported ones.

The effort parameter touches speed and cost together. Several Claude models accept it, and it exchanges intelligence for quicker, cheaper responses. Adjusting effort frequently gives a better result than replacing the model. The sound starting value is the effort level recommended for the model in use. From there, evals (the tests that a team runs against its own use case) show whether to move the level up or down.

Consider a team whose model answers accurately but costs more than planned. If the model supports effort, a lower level is worth testing before any migration. If the complaint is slow output and the budget has room, fast mode on a supported model is the control that fits.